Priya leads testing for a payments app, and her team keeps every test case and run result in Qase. She wants help making sense of all that data with Claude, but she does not want a second copy of it living somewhere else and drifting out of date.

Quality Supervisor, a plugin listed in the Claude marketplace at claude.com/marketplace/plugins/quality-supervisor, fits that condition. Its listing describes it as "Agentic QA quality-intelligence for Qase", where QA means quality assurance. The plugin is driven through the Qase MCP server, and Qase remains the system of record, meaning the authoritative home of the team's test data. To get it, Priya opens the listing page and chooses "Add to Claude", which opens in a new tab.